Years of city council minutes are loaded into one prompt by a local-history search tool. A developer copied a header for very long prompts into the first request from an old snippet and now wonders whether the retry after a refusal should carry it too.

The header is the beta `context-1m-2025-08-07`. On models whose context window is 1M tokens, it has no effect. When such a request may be retried with fallback credit, the Claude Platform beta (`fallback-credit-2026-07-01`) that avoids paying twice to cache a conversation, the header belongs on neither request: leave it off the original and off the retry.

Removing it from only one side is the mistake to avoid. It isn't among the betas exempt from matching, and a refused request and the retry that carries its `fallback_credit_token` must send the same betas.